Generator-verifier, a multi-agent pattern in which one agent drafts and another evaluates, is illustrated by Anthropic with a hypothetical support system that writes email responses to customer tickets. The generator drafts a response from product documentation and ticket context. The verifier checks accuracy against the knowledge base, evaluates tone against brand guidelines, and confirms that each issue raised is addressed. Failed checks return to the generator with feedback naming the exact problem.